Search the connected tools, or upload the files in the chat? That one up-front question to the advisor is how intake gets moving when a new prospect is named but nothing is attached, a situation treated as an ordinary way to begin. The files are still needed eventually, and the prospect's name is required on either path. The question opens Step 1, "Find the Files", of the prospect-intake skill in Claude for Financial Advisors, Anthropic's plugin for Claude Cowork.